**What makes a Claude prompt expensive**

Developers who want to lower the cost of an application built on the Claude API often begin by shortening the system prompt. Measurements on benchmark evals point elsewhere. Cost follows the extra actions that a prompt sets in motion, and the number of words matters much less. One cost decomposition found that a single additional tool round raised the per-case cost by about a third. Text that was longer but caused the model to do nothing new was close to free, on the condition that prompt caching covered it.

An action-triggering instruction is a line that makes the model do more work: call a tool again, repeat a lookup, or reason through a question a second time. Two such lines stood out in the measurements. Telling the model to "verify twice" raised per-case cost by 48%, because it produced duplicate lookups and renewed deliberation. Telling it to "be maximally thorough" raised per-case cost by 39%, because it produced tool calls that the task did not need. Added together, those two phrases cost about double what every other measured cost-adding pattern cost in total.

This ranking sets the order of work. An audit for instructions that provoke redundant actions comes first, and word trimming comes afterward. The same logic explains why removing an ignored instruction saves nothing. When transcripts show almost no trace of the behavior that an instruction asks for, the model is not acting on it, so the text triggers no actions. While it stays cached it costs almost nothing, and deleting it leaves the bill where it was.

These figures describe the shape of results to expect, and each application should measure them again on its own eval.